Identical tiles in a grid meant to show several different products look like an error to anyone viewing the post. Reusing one photo to fill an empty image slot is therefore something Claude must ask the business owner about first, never something it does on its own. The instruction comes from the Shopify reference in Anthropic's social-content-engine skill, part of the small-business plugin.